To get a morning brief of legal-relevant items from Anthropic's legal plugin (anthropics/knowledge-work-plugins), a user types `/brief daily`. A research brief on a specific legal question comes from `/brief topic [query]`, and a rapid brief on a developing situation comes from `/brief incident [topic]`. All three are modes of one skill, `/brief`, whose hint `[daily | topic <query> | incident]` lists them. Typing the command without a mode leads Claude, under the skill's instructions, to ask the user what kind of brief they want.